A marketing specialist knows precisely which weekly process wastes her team's time, but she cannot program and assumes that building an automated helper belongs to developers.

Yusuke Kaji of Rakuten would question that assumption. In Anthropic's July 2026 article, the General Manager of AI for Business and his team said the constraint on building agents used to be who could write code, and had become who understands the business problem.

Kaji explained it this way: "The modern corporation is designed to minimize the cost of communication. I believe agents like Claude Code can shine when we work with them to minimize the cost of new innovation as well, like a quick transition from idea to production." Give a capable person agents that hold context and taste, he said, and "it allows the hidden talent to unlock their potential and scale their potential 100 times more."